OpenTelemetry tracing in the Anthropic Ruby SDK produces trace data for calls to the Claude API. It depends on one condition: the application has registered an OpenTelemetry tracer provider. Once a provider is registered, the SDK emits a span for each request that it sends, and those spans can be sent to an observability platform.